A hydrology researcher keeps a long Jupyter notebook of river-gauge plots and wants one mislabeled axis fixed in a single cell, leaving the rest alone. Claude Code handles this with its built-in NotebookEdit tool, which changes a notebook one cell at a time and picks out the cell to change by its `cell_id`. She can ask Claude to correct the plotting cell, and the edit goes to that cell.

Her colleague then tries the same request on an old notebook saved in the Windows-1252 encoding, and the edit is refused. That outcome is expected. NotebookEdit declines to change some files that aren't encoded as UTF-8, and a Windows-1252 notebook is one of them.